Before Team or Enterprise members can let Claude operate apps (a beta feature) or read folders in Claude Duet for Mac, an Owner or Primary Owner has to enable a setting that starts off disabled. An organization that switched it on for Claude Desktop has thereby switched it on for Claude Duet. Using it remains each member's decision, and anyone with a custom role needs the Computer use permission as well. The setting is Computer use, found at Organization settings > Capabilities > Claude Desktop > Computer use.